**Q: We have staff in several states. I assume the handbook-updates skill only checks whether our existing state addenda still work, and won't notice if a new state now needs one. Correct?**

No, it asks about new ones too. A state supplement is a state-specific addition that modifies a handbook section. For each supplement listed in the plugin's CLAUDE.md configuration file, the `handbook-updates` skill in Anthropic's employment-legal plugin tells Claude to ask three questions:

1. Does this supplement modify the section being changed?
2. Does the change make the supplement obsolete, wrong or incomplete?
3. Does the change create a need for a new supplement in a state that didn't need one before?

The third question covers the case you raised, and "new supplement needed" is one of the actions in the skill's output table.